Each request from a furniture-assembly assistant carries an exploded diagram, where Claude must point at specific screws, and a large brand emblem that only identifies the maker. Shrinking would break the pointers but wouldn't hurt the emblem. The developer considered splitting every call in two.

One Messages request is enough, because the Claude API's `oversized_image` setting belongs to each image block, and a block is checked only against its own value:

```json
[
  {
    "type": "image",
    "source": { "type": "base64", "media_type": "image/png", "data": "..." },
    "transformations": { "oversized_image": "error" }
  },
  {
    "type": "image",
    "source": { "type": "base64", "media_type": "image/png", "data": "..." },
    "transformations": { "oversized_image": "downsize" }
  }
]
```

The first block, the diagram, triggers a 400 `invalid_request_error` if it would be resized. The second keeps automatic resizing. `"downsize"` is the default, so leaving `transformations` off the emblem has the same effect.